**Do we pay for requests that went through after we crossed our limit?**

*Our batch of overnight jobs on Claude Models on Google Cloud (Anthropic managed) ran well past the spend limit I configured. I assumed the overage would be waived.*

It isn't waived; you're charged for it. Recent usage can need a few hours before it's counted, so requests may go on succeeding for some time after you pass a limit you set or your tier's monthly cap. Once a limit you set is reached, requests return the spend limit error.

When choosing the number, note that spend is tallied at list prices, with discounts not yet applied. Setting the limit somewhat below your true ceiling leaves room for the counting delay.